**I've read a PNG chart into memory as bytes and want Claude to describe it. Later I'll have PDF invoices too. Do I encode these myself first?**

Leave the encoding to the SDK. The Anthropic Rust SDK (beta) takes raw bytes and does the base64 encoding for both images and PDFs. For the chart, build an image block with its media type and put it in a user message next to your text:

```rust
let turn = MessageParam::user([
    ImageBlockParam::from_bytes(bytes, Base64ImageSourceMediaType::Png).into(),
    ContentBlockParam::text("Describe this chart."),
]);
```

Note the `.into()` after the image block. For an invoice, create the block with `DocumentBlockParam::from_pdf_bytes(bytes)`, again passing the unencoded file contents.